The `cold-start-interview` skill in the corporate-legal plugin (Anthropic's claude-for-legal repository) separates quick questions from those needing a typed answer or an upload, such as a prior issues memo, board minutes, consent precedent or org chart. For the second kind, Claude is told to say "This one needs a typed answer — I'll wait" and not move on until the user responds. For uploads, the user may paste the contents, share a file path or say "skip for now," and a skip is flagged as a gap in the practice profile.